Pretraining is the initial process of training a language model, carried out on a large unlabeled corpus of text. Claude's underlying model is autoregressive, and autoregressive language models are pretrained on a specific objective: given the previous context of text in a document, predict the next word.